**From a CSV to a narrative report**

Someone who is handed a CSV and asked what is interesting in it can have an agent write the answer as an HTML report with narrative text and interactive charts. A zip of CSVs works too. The data is mounted as a file in a sandboxed environment, and a Python notebook with `"anthropic>=2.0.0"` and `python-dotenv` installed runs the agent on this model:

```python
MODEL = "claude-sonnet-5-5"
```

The Claude Cookbook tutorial that walks through this build appeared on April 8, 2026, under the title "Build a data analyst agent with Claude Managed Agents".